Locking Claude's channel instructions in many Slack channels at once is done from a wider scope: a workspace's page covers the channels in that workspace, and the **Slack** page covers all connected ones. The lock doesn't reach a channel manager working in an assigned channel, who keeps using the **Configure** page to change instructions, the default model and **How Claude participates**. The Claude Tag control for this is **Channel member edits**, set to **Block**.